Business context is, according to Anthropic's data team, the layer most teams skip and the one the team itself underrated longest. Its June 3, 2026 article on self-service analytics with Claude says an agent that doesn't understand the business answers what the user asked but not what they meant. Such an agent won't know that "the Q2 launch" refers to a specific product or that two teams define a term differently. Anthropic pipes in a company knowledge graph of indexed docs, roadmaps, decision logs and organizational structure so the agent can resolve ambient references and ask better clarifying questions.